A developer building a documentation server mostly serves resources and prompts, with few tools. Reading about a new way for servers to request things from clients, she sees only examples of tool calls and questions to users, and concludes that it has nothing to offer her.

The examples are stand-ins. Multi Round-Trip Requests, in Model Context Protocol (MCP) proposal SEP-2322 (created 2026-02-03, status Final), is intended as a generic mechanism for handling any server-initiated request in the context of any client-initiated request. Where it says tool call, it applies equally to resource or prompt requests, for example. Where it says elicitation request, it applies equally to sampling requests, for example. One limit remains: SEP-2322 also restricts which client requests may carry a server-initiated request, so she should confirm her cases in the current MCP specification and its changelog.